An analyst's agent wrote a half-finished report to disk and left a background process running, then went quiet. If she sends a follow-up message later, what will still be there? In the claude-quickstarts NVIDIA OpenShell demo, a sandbox is tied to the session rather than to an individual work item. When the worker exits, `on-work.sh` stops the sandbox. Stopping kills every process inside, so the background job is gone, but `/workspace` and `/tmp` are kept, so the report survives.

Her next message creates a new work item, which restarts that same sandbox with a new session token. According to the demo's README, creating or restarting a sandbox took under a second in testing.